**Getting a reason and a verdict for each RAG answer**

To learn whether a retrieval augmented generation (RAG) pipeline produces right answers, a developer can have a model hold each generated answer against a reference answer and report both why and whether it matches. A failing answer comes back like this:

```xml
<content>
<explanation>The Generated Answer is incorrect because ...</explanation>
<is_correct>false</is_correct>
</content>
```

The reasoning sits in `<explanation>`, and `<is_correct>` contains only `true` or `false`. Repeated across 100 questions, this comparison of Generated Answer and Correct Answer forms the end-to-end evaluation in Anthropic's Claude Cookbook RAG guide of July 2, 2024, whose recorded run used Claude 3.5 Sonnet as judge.